Recent, favorite, shared and private pages each have their own listing tool when a Notion workspace is connected to Claude. The names are `notion-list-recent-pages`, `notion-list-favorite-pages`, `notion-list-shared-pages` and `notion-list-private-pages`. Together they account for four of the 24 tools that the Claude marketplace shows for the Notion connector.